Removing content and flagging it for review are the two actions that the clauses of the sample user-generated content policy in Anthropic's claude-cookbooks content moderation recipe call for. Personal attacks (clause 1.1) and content exposing anyone's personal information (clause 2.1) are removed, while links from new accounts (clause 3.2) are flagged. Four headings organize the numbered clauses: 1. Conduct, 2. Privacy, 3. Spam and promotion, and 4. Reviews. The document is the example "Community Content Policy" written for the sample company Northwind Media.